**Choosing the date for a strict check**

The crypto library used by a farm-equipment marketplace already handles ML-DSA-65, so its developer plans to reject anything missing that signature from the first day the key signs.

Requiring the signature is right, but the date is a week too early. Checkpoints, the signed statements that commit to the entries of the Access Transparency transparency log (in beta, read by eligible customers through the Compliance API), gain an ML-DSA-65 signature beside the ECDSA one from February 5, 2027. A custom verifier that supports ML-DSA-65 should require that signature too, yet before February 12, 2027, it should accept a checkpoint without it. A Python date gate expresses the rule:

```python
from datetime import date

require_ml_dsa_65 = date.today() >= date(2027, 2, 12)
```

Teams that run `axt-verify` instead of their own code have nothing to change for this addition.